**`client.messages.create` with a JSON schema hash in the Claude Ruby SDK**

`client.messages.create` accepts a raw JSON schema for structured outputs as a plain nested hash. The client comes from `Anthropic::Client.new`, and the model can be a constant such as `Anthropic::Model::CLAUDE_OPUS_5_6`. Inside `output_config`, the `format` hash has `type: "json_schema"` and a `schema` key.

```ruby
client = Anthropic::Client.new

response = client.messages.create(
  model: Anthropic::Model::CLAUDE_OPUS_5_6,
  max_tokens: 1024,
  messages: [{ role: "user", content: "Invoice 204 has been paid." }],
  output_config: {
    format: {
      type: "json_schema",
      schema: {
        type: "object",
        properties: { invoice: { type: "string" }, paid: { type: "boolean" } },
        required: ["invoice", "paid"],
        additionalProperties: false
      }
    }
  }
)
```

Unsupported schema features produce a 400 error, and each object must set `additionalProperties` to `false`.